**The Kajabi Connector for Claude**

Among the listings in the Claude marketplace is one for Kajabi, presented under the tagline "Build and grow your Kajabi business with Claude." The listing describes a connector that lets Claude manage a creator business directly inside Kajabi. It does so through a set of named tools, each one an action that Claude can call.

According to the listing, the work Claude can take on through the connector falls into several areas. On the product side, it can build courses and coaching products and manage offers. In email, it can draft broadcasts and sequences. For the web, it can publish blog posts and landing pages and update the theme content of a creator's site. It can also search contacts and products.

Some of the connector's tools look things up instead of making something new. The listing calls these read tools and names three of them: `search_contacts`, `list_orders` and `get_site_summary`. Their stated purpose is to help users analyze their audience and revenue without leaving Claude.

The two kinds of capability cover different parts of the same business. A creator working in Claude can ask about contacts and orders, and can also ask for a course, an email sequence or a landing page, with both kinds of request handled by the Kajabi connector.